**What type represents a runnable Claude tool in C#, and which part executes when Claude asks for it?**

The type is `BetaRunnableTool`, used with the beta tool runner in Anthropic's C# SDK. It combines two things. `Definition` holds the tool's JSON schema, and `Run` is the delegate that executes when Claude calls the tool.

```csharp
var getWeatherTool = new BetaRunnableTool
{
    Name = "get_weather",
    Definition = new BetaTool
    {
        Name = "get_weather",
        Description = "Get the current weather in a given location.",
        InputSchema = new InputSchema
        {
            Properties = new Dictionary<string, JsonElement>
            {
                ["location"] = JsonSerializer.SerializeToElement(new { type = "string" }),
            },
            Required = ["location"],
        },
    },
    Run = (toolUse, _) =>
    {
        var location = toolUse.Input["location"].GetString();
        return Task.FromResult<BetaToolResultBlockParamContent>(
            $"Weather in {location}: 20°C, sunny"
        );
    },
};
```

Define one `BetaRunnableTool` for each tool. Here `Run` reads Claude's argument from `toolUse.Input`.